**Q: Am I remembering correctly that Lyft's marketing chief called brand.ai the first tool he'd seen that really understands a brand?**

You are. Brian Irving, Chief Marketing Officer at Lyft, said so in Anthropic's case study on brand.ai, the Claude-powered brand management platform. His words were: "Brand.ai is the first tool I've seen that actually understands the brand and culture and powers better, faster work for marketers and partners." Irving set that against his view that brand "has always been important but incredibly manual, time consuming and expensive work, especially at a global scale." He also said that his priority as a CMO is growing the brand so that the business can grow in the most efficient way possible.